**Q: We added a second host to our Claude Enterprise MCP tunnel, and our proxy inspects TLS. Should I expect extra certificate authorities in the fingerprint comparison?**

Neither change should add one. An added host uses its first host's certificate authority (CA), and you shouldn't expect a forward proxy's CA among the fingerprints.

What you do need is full coverage of the tunnel's installs. Print the CA fingerprint of each one, including installs that are stopped and installs that share a cluster or host with another. On Helm, use each install's own name and cluster context. On Docker Compose, use each install's own deployment directory. An Owner then compares what you printed with **Certificates** on the tunnel's page.